**How instrument-data-to-allotrope handles uncertain field mappings**

`instrument-data-to-allotrope`, a skill in Anthropic's bio-research plugin, includes an instruction for cases where Claude is unsure how to map a field to the Allotrope Simple Model (ASM). Its examples of such doubt are whether a value is raw or calculated data, and whether it is a device setting or an environmental condition. Claude is told to refer to `references/field_classification_guide.md` for guidance and, when ambiguity remains, to "confirm with the user rather than guessing."